Skipping deployment entirely is possible for an AI app made in the Claude app: when it is finished, a link is enough to share it instantly. Anthropic described this on July 25, 2025 in "Build and share AI-powered apps with Claude," the article that introduced Claude-powered artifacts, which are artifacts able to interact with Claude through an API.